**Q: My triage from the litigation-legal plugin has "SME VERIFY" all over it. Who's supposed to sign off on those, and why so many?**

SME stands for subject-matter expert, which the `litigation-legal` plugin in Anthropic's claude-for-legal repository defines as a licensed attorney qualified in the relevant jurisdiction or area. The marker looks like this:

```
[SME VERIFY: specific judgment call]
```

It flags a judgment that requires that expert's review, such as a merit read, a significance tag, objection strength or privilege status. Seeing many of them is by design: the plugin's README says the marker is used liberally and that "anything judgment-heavy should carry this." Until those markers are resolved, the triage is not final.